Customer-owned storage on Amazon S3, for the Enterprise Frontier Safeguards (EFS) beta, needs three kinds of resources: an S3 bucket, an encryption key, and roles. The customer creates all of them in the customer's own cloud account. The key encrypts the bucket, and the roles are what give Anthropic access to it.